**A block that lost its beginning after a resume**

If a client drops repeated stream output before assembling a block, the finished block is missing its opening text. The cause is how a paused Claude turn continues: the stream of the resuming request does not pick up at the cut-off point but resends the unfinished block from its start. All deltas therefore go into the block, and only the on-screen view leaves out the part that the user has seen. The resent portion is easy to recognize, because Resumable Messages (beta, `resumption-2026-10-08` header) flag it with `replayed: true`.